Tomba MCP Server is a plugin listed in the Claude marketplace. Its listing describes it in one line as an "MCP server for Tomba email finder and verification API," so the service behind it is Tomba, and the two jobs named in that summary are finding email addresses and verifying them. The plugin's page sits at https://claude.com/marketplace/plugins/tomba-mcp-server and carries an "Add to Claude" link.